**Half our company signs in with Okta and the other half with Microsoft Entra ID. How should that shape our Claude Enterprise setup?**

Start by finding out whether those two identity providers can be joined into one shared sign-in. If they can't, your company splits Claude Enterprise along identity lines: one organization per identity boundary. In your case the Okta side would have one organization and the Entra ID side another, each configured on its own.

An organization is the boundary around members, groups, settings, and data, so the two won't share projects, conversations, artifacts, or custom skills, and you make the rollout decisions for each one separately. If a shared sign-in is possible, having two identity providers isn't by itself a reason to split.